# Handover note: you now own a Kubernetes install on release 0.15.0

You're taking over a self-hosted Claude Managed Agents deployment on Kubernetes that must move from 0.15.0 to 0.20.0. Find out four things before you schedule the maintenance window.

**What is the server's Deployment called?** Releases after 0.15.0 call the server `cma-server` where earlier ones said `cma-onprem`. The server's resources carry the label `anthropic.com/role=server`, so this lookup returns the name:

```bash
server=$(kubectl -n cma-server get deployment -l anthropic.com/role=server -o jsonpath='{.items[*].metadata.name}')
echo "$server"
```

Empty output is a cue to check that `kubectl` points to the right cluster. The same label has the values `dispatcher` and `sandbox` on other components.

The name decides `earlierNames` in the server values file: `true` for a Deployment named `cma-onprem`, `false` for one named `cma-server`. `helm upgrade` requires the setting, and it stays in the file for later upgrades. With `true`, you use the earlier object names in commands.

**Does a sandbox values file have `egress.mode: gateway`?** If so, name the server's Services in that file, or `helm upgrade` fails. An install on 0.14.0 or earlier would also have to set `egress.mode` in every sandbox values file.

**What still says `cma-onprem`?** Scripts, imports, and alerts that name a command or an SDK helper package need updating.

**Does Argo CD or a similar tool manage the deployment?** Its automated sync can undo your changes and restart what you stop. Turn it off when the window starts. It stays off until everything runs again and what the tool deploys from matches what you deployed.